**Deciding which skills to maintain**

The head of a finance team maintains a dozen skills that her analysts use with Claude, and she has time to update only a few this quarter. She would rather choose from usage data than from hallway impressions, starting with the last day of the month-end close.

In the Claude API's organization Analytics API, Get Skill Usage supplies that data:

```
GET /v1/organizations/analytics/skills
```

The response gives per-skill usage for a given day, which lets her compare one skill with another on that date. Results use cursor-based pagination: they are split into pages, and the cursor leads from each page to the next, so her comparison is complete only after the last page. `AnalyticsSkillGroupBy` lists the dimensions for grouping skill activity as `"product"`, `"rbac_group_id"` and `"user_id"`.